# Decision Guide: Ports and Credentials for Rivet Modules

Which `RIVET_` keys a Rivet-based Zoom integration sets depends partly on its modules. The questions below draw on the Rivet SDK environment variable reference in the partner-built Zoom plugin for Claude.

**Does the integration run one module?** Then the relevant port key is `RIVET_PORT`, the single-module HTTP receiver port. Setting it is optional, and the default is often 8080.

**Does it run several modules?** Use the multi-module port key that belongs to each one:

| Module | Port key |
|---|---|
| Chatbot | `RIVET_CHATBOT_PORT` |
| Team Chat | `RIVET_TEAMCHAT_PORT` |
| Users | `RIVET_USERS_PORT` |
| Meetings | `RIVET_MEETINGS_PORT` |
| Phone | `RIVET_PHONE_PORT` |
| Accounts | `RIVET_ACCOUNTS_PORT` |
| Video SDK | `RIVET_VIDEOSDK_PORT` |

**Is one of the modules `videosdk`?** A caution applies. Rivet's `videosdk` module constructor takes `clientId` and `clientSecret` fields, but in this module those names map to Video SDK credentials for whichever app type you configure. The reference advises validating them with the current Video SDK credential model before release.

**Which keys stay required regardless of these answers?** Only `RIVET_CLIENT_ID` and `RIVET_CLIENT_SECRET` are marked as always required. The reference describes them as the OAuth or product client ID and client secret used by the module, and it locates them in the Zoom App Marketplace under your app, then Basic Information.

**Is it a receiver flow?** Add `RIVET_WEBHOOK_SECRET_TOKEN`, which verifies webhook requests, using the Secret Token from the Marketplace's Feature / Event Subscriptions / Access page.